**Q: Peak lists, size histograms, baseline-corrected spectra, curve fits. ASM locations?**

All four count as processed data in the field classification guide of the instrument-data-to-allotrope skill, which belongs to the Bio-Research plugin in anthropics/knowledge-work-plugins. Two of them have named fields in the Allotrope Simple Model (ASM): a peak list of integrated peak results goes in `peak-list`, and cell size distribution histogram data goes in `cell-diameter-distribution`. For the other two the guide names no specific field and places them in the `processed-data-document`. That covers baseline-corrected data, such as corrected spectra, and fitted curves, such as a standard curve fit. The category as a whole sits under `processed-data-aggregate-document`.